A university lab's technician hosts compiled builds of a media tool on the department server, which is short of space. He asks whether the code behind those builds can live on a partner institute's machine instead. The tool is under the GNU General Public License v3.0, the license that THIRD_PARTY_NOTICES.md in the anthropics/skills repository reproduces for FFmpeg 7.0.2.

Section 6(d) allows it. When object code (the non-source form) is offered from a network server, the Corresponding Source, meaning all source code needed to generate, install, run and modify the work, may sit on a different server, operated by him or a third party, that supports equivalent copying facilities. He must maintain clear directions next to the object code saying where to find it. The obligation stays with him: whichever server hosts it, he must ensure it is available for as long as needed to satisfy these requirements.